**Q: I'm new to the `k12-lesson-differentiation` skill. What will the math teacher plan actually contain, start to finish?**

The outline in the anthropics/k12-teacher-skills repository opens with the title "Differentiation Plan: [Lesson Title]" and a header giving the standard verbatim, the grade, the duration in minutes, the curriculum (IM, meaning Illustrative Mathematics, or General) and a line on learner needs.

Nine sections follow in a fixed order:

1. Learning Objective
2. Differentiation Overview
3. Tier Design
4. Formative Check
5. Anchor Activity
6. Flexible Grouping
7. Why this works (1)
8. Why this works (2)
9. Next Steps

When no specific needs were provided, the learner-needs line reads: "UDL defaults applied — sentence supports and vocabulary support across all tiers." UDL stands for Universal Design for Learning.